# How to set up Claude Tag to write notes and file tickets from call transcripts

These steps are for a team whose call recorder posts transcripts into a project channel and who wants Claude Tag to turn each transcript into notes and tracker tickets.

1. **Add Claude to the channel.** If the team is new to Claude Tag, add @Claude to the channel and see what it can read there.
2. **Connect the tracker.** Make the connection in the project channel where the recorder posts its transcripts.
3. **Check what the connection can do.** Include ticket filing in your request only if Claude's tracker connection in this channel is able to create tickets. If there is more than one board, say which one to use.
4. **Turn on proactive replies.** The setting is called Respond automatically. When it is on for the channel and the recorder includes @Claude in its transcript posts, Claude picks up each of those posts with no teammate tagging it.
5. **Assign the job as a standing responsibility.** This is an ongoing instruction that you send a single time in the project channel. After that, Claude reads every transcript the recorder posts and answers in that post's thread.

A standing responsibility for a team with several boards might read:

> @Claude, whenever the recorder posts a call transcript here, reply in its thread with the decisions and action items. File a ticket for each action item on the Onboarding board, and publish the notes as a page.

The board name in that message is an illustration, so substitute your own. You do not repeat the message for the next call or the one after it.